**The `resumption-2026-10-08` beta header**

`resumption-2026-10-08` is the beta header for Resumable Messages on Claude Platform. The feature lets a developer resume an unfinished Claude turn by sending a resumption token on a later request. Its status is beta, and two sets of terms govern it. The first is the customer's own agreement with Anthropic, for example the Commercial Terms of Service. The second is the Beta Services section of the Service Specific Terms.